An Agent Skill differs from a prompt in lifespan and in loading. The Skill, a filesystem-based package of instructions and resources for Claude, is created once and then loads on demand. A prompt is an instruction at the level of a single conversation and fits a one-off task. Because a Skill loads when needed, the same guidance does not have to be restated in every new conversation.